**Worked example: assembling content deltas in Managed Agents**

The Managed Agents Sessions API (beta) defines delta types for previewing an event in fragments. `BetaManagedAgentsDeltaType` has two possible values, `"agent.message"` and `"agent.thinking"`. A fragment of content is a `BetaManagedAgentsDeltaContent` object with `type: "content_delta"`. Its `content` field is a `BetaManagedAgentsTextBlock`, which has `type: "text"` and a `text` string at least one character long. That block is a partial element of the content array, shaped the same way as the elements that the buffered `agent.message` carries in its content.

Suppose a client receives these three fragments for one previewed event.

```json
{"type": "content_delta", "index": 0, "content": {"type": "text", "text": "The build "}}
{"type": "content_delta", "index": 0, "content": {"type": "text", "text": "passed."}}
{"type": "content_delta", "index": 1, "content": {"type": "text", "text": "Next step:"}}
```

The optional `index` number names the entry of the previewed event's content array where each fragment lands. One rule governs it: insert the content as that entry when the index is new, and append to the existing entry otherwise.

The first fragment has index 0, which the client has not seen, so its block is inserted as entry 0. The second repeats index 0, so its text is appended to that entry. The third introduces index 1 and becomes a new entry. The assembled content array is:

```json
[
  {"type": "text", "text": "The build passed."},
  {"type": "text", "text": "Next step:"}
]
```